**Q: I'm new to this. What actually is Claude Managed Agents, and what does it give me?**

A: Claude Managed Agents is a suite of composable APIs from Anthropic for building and deploying agents at scale. It supplies three things needed to get long-running agents into production: the harness, the security controls and the infrastructure. According to Anthropic, the harness is tuned to Claude, so tool calls, context handling and retries match how the model behaves. Teams on Amazon Bedrock can build with it through Claude Managed Agents for Amazon Bedrock, released in public preview, under the governance and infrastructure they already use.